**How long is the first K-12 course on Claude Academy? Can I do it in a planning period?**

Probably not in a single planning period, since it runs about 3 hours. The course listed first under "Start here" in Claude Academy's Claude for K-12 collection is "AI Fluency for pK–12 educators," and it consists of 10 lessons plus 1 quiz. Don't confuse it with the similarly named "AI Fluency for pK-12 Train the Trainer," the second item in that list, which has 4 lessons and takes about 45 minutes.